Coaches using a swim-club app can see past executions of the agent job that drafts training plans, yet the "go now" button gives them HTTP 403. The developer had expected one level of access to cover both.

Claude Models on Google Cloud (Anthropic managed) treats these as different IAM permissions. The job is a deployment, and its executions are deployment runs. Reading runs through `GET /v1/deployment_runs` or `GET /v1/deployment_runs/{deployment_run_id}` needs `deployments.get`, which the Admin, User and Viewer roles all include. Triggering the deployment needs `deployments.run`:

```
POST /v1/deployments/{deployment_id}/run
```

That permission is in `roles/claude.admin` and `roles/claude.user` only. The coaches' calls use `roles/claude.viewer`, which explains the symptom. The developer sends the button's request from an identity that holds `roles/claude.user` and leaves the history screen as it is.